A small agency updates a client's PHP news site, moving the Anthropic PHP SDK (anthropic-sdk-php) from 0.3.0 to 0.4.0. The logging code that dumped SDK objects with `toArray()` fails right away, and several client calls no longer match what the SDK expects.

These are the breaking changes of version 0.4.0, released on 2025-11-24, and there were three. Client methods were redesigned. The `toArray()` alias to `__serialize()` was removed as confusing, in favour of `toProperties()`. Services and service contracts were exposed. The agency's developer replaces each `toArray()` call on SDK objects with `toProperties()` and revises every client call to fit the redesigned methods. The same version added raw methods, support for raw responses and real enums, which become available once the migration is done.